**Decision Guide: Choosing a Model and Effort Level in Claude Cowork**

Claude Cowork, Anthropic's agentic AI system for knowledge work, does not use Claude Fable 5 unless you select it. When Anthropic published its guidance on July 16, 2026, the default model was Claude Sonnet 5. The questions below follow Anthropic's recommendations.

**1. Is this an everyday task you would handle yourself in quick passes?**
Claude Sonnet 5 is the right choice.

**2. Is it deep work with a clear shape, where you know what the end result looks like?**
Claude Opus is a dependable choice.

**3. Is it one of your most complex or ambiguous projects, perhaps out of reach for prior models?**
Select Claude Fable 5. Anthropic recommends reserving it for your most important work, especially jobs that use multiple tools and call for a series of judgment calls. Claude Fable 5 spends more time thinking and consumes more of your usage limits, a cost that may be worth paying when work is time-consuming or costly to get wrong.

**4. With Claude Fable 5 selected, which effort setting fits?**
Claude's effort setting tunes the choice further.

- *Higher effort:* Claude Fable 5 does more planning before it starts a job and checks in more during the run. Anthropic advises keeping effort higher for complex or multi-step projects that you expect Claude to complete from beginning to end.
- *Lower effort:* The response comes faster. Anthropic suggests considering it for tasks that still need frontier judgment but not deep exploration, such as agentic runs made of many easy steps, or work whose result is easy for Claude to check.